`/ip-legal:clearance`, the trademark triage skill in Anthropic's claude-for-legal repository, states that the framework for likelihood of confusion is jurisdiction-specific and warns Claude against applying the wrong one. US federal circuits use multi-factor tests such as *du Pont*, *Polaroid* and *Sleekcraft*. The EU applies global appreciation under Art. 8(1)(b) EUTMR. The UK, under TMA 1994 §5(2), follows the EU global appreciation approach post-Brexit, but its case law is diverging, so the skill tells Claude to check for UK-specific decisions.